**Getting default sampling by omission on the Claude API**

Some request builders always write out sampling values, filling in defaults when the caller gives none. That habit breaks under Claude API version `2026-10-21`, because the presence of the field is what returns a 400 error. The way to get default sampling, with a temperature of 1.0, is to leave the fields out, which matches how `2023-06-01` treats a request that omits them. In both Messages requests and Message Batch requests, the keys to strip are `temperature`, `top_p` and `top_k`.